The library set available to the Claude API's code execution tool is fixed in advance. This server-side tool runs Claude's code in a Python 3.11 container that ships with pre-installed packages such as pandas, matplotlib and sympy. Nothing can be added to that set at runtime. The cause is the sandbox itself: the container has no internet access, so no other packages can be installed while code is running.